**Read-only, per-setting entries for a connected Slack workspace**

The guest policy, instructions, model and reply mode of a connected Slack workspace each have an entry of their own in the Anthropic Terraform provider (public beta), and the attributes beneath those entries are read-only. All four entries belong to the nested `sources` schema of the `anthropic_beta_claude_tag_slack_workspace` resource, where their paths are:

```text
sources.reply_mode
sources.model
sources.instructions
sources.guest_policy
```

These four are among the per-setting entries in `sources` and are not the full list.